Maurice Rochau, Senior Product Manager at Grafana Labs, predicted in Anthropic's Grafana case study that "AI will greatly shape the observability space." He described agents sifting through relevant incidents and data to give a cohesive map of the situation while humans focus on delivering fixes. Grafana, which built its Grafana Assistant on Claude, planned to explore Model Context Protocol integrations further to give customers more tools for solving observability challenges.